# Troubleshooting Claude Code under managed settings (2.1.247 and 2.1.248)

Managed settings are the Claude Code settings that an organization's administrator controls. Run `claude --version` first, because each entry depends on the release.

**Symptom: server-managed settings do not seem to apply.**
Version 2.1.248 (August 27, 2026) added diagnostics for this case. A warning appeared at startup when the settings failed to load, and both `/doctor` and `/status` gained a line that explained either the load failure or why the settings weren't fetched. The reasons listed for not fetching were a Bedrock, Vertex or third-party provider, and a custom `ANTHROPIC_BASE_URL`.

**Symptom: Claude Code exits as soon as it starts.**
Check whether organization sign-in enforcement is involved. Version 2.1.247 (August 26, 2026) changed it to exit at start when the administrator's managed settings could not be read. Host-supplied settings or per-user Windows registry settings did not prevent the exit.

**Symptom: logs show `[3P telemetry] OTEL diag error`, but the OpenTelemetry (OTel) collector is healthy.**
Before 2.1.248, failures to export Anthropic's own telemetry were logged under that label, and they could be mistaken for a fault in your collector. Version 2.1.248 moved those failures to debug level under the label `[Anthropic telemetry]`.

**Symptom: analytics are off even before anyone logs in.**
This is expected when managed settings force gateway login or a custom OAuth deployment is configured. Version 2.1.247 changed analytics to stay off from startup in those setups, not only after login. Version 2.1.251 (August 28, 2026) later revised part of this: forced gateway login alone no longer turned analytics off before sign-in.